One recovery routine covers every kind of throttling on the Claude Tag API, a beta API that Claude Enterprise organizations use to manage Claude Tag in Slack. The request may have gone over the organization's read limit or change limit, or a channel setup request may have run into rate limits that Slack itself imposes. Each case yields a `429`, after which the caller pauses and then sends the request again. The length of the pause, in seconds, is in the `retry-after` header.